**Q: Where should my chat UI show a "loading page" spinner when I stream Claude Messages API responses that use the web fetch tool?**

Show it between the URL and the result. With streaming enabled, web fetch events are part of the same stream as Claude's text, and the stream pauses while the content is retrieved. The order is:

1. A `server_tool_use` block named `web_fetch` starts.
2. The URL streams in through `input_json_delta`.
3. The stream pauses while the fetch runs.
4. The `web_fetch_tool_result` block arrives.
5. Claude's response continues.

Start the spinner once the URL has streamed, and remove it when the result block appears. That quiet gap is an expected part of a streamed fetch.